**customize (Corporate Legal plugin)**

customize is the component of the Corporate Legal plugin, listed in the Claude marketplace, that offers guided customization of a user's corporate practice profile. The listing says that it lets the user change one thing without re-running the whole cold-start interview, which is the interview run by the plugin's cold-start-interview component. Settings it can adjust include risk posture, escalation contacts and active modules.